**An ordered Office agents transcript in either deployment mode**

An organization that wants an ordered record of an Office agents interaction can get one whether its users sign in with Claude.ai or it authenticates against Amazon Bedrock, Google Vertex AI, or a gateway. Both modes yield a complete transcript in sequence, built from prompts, tool inputs, tool outputs, and approval decisions; the spans omit the assistant's response text. The method is user session reconstruction from the spans received by a custom OpenTelemetry collector, with direct provider deployments needing an extra correlation against identity provider logs to name the user.